**Q: Our company has three Claude Team plans and nothing else. Can we enroll in centralized management?**

No. Centralized management, the admin console at admin.claude.com for a company's parent organization, is in beta on Enterprise plans, and two kinds of parent organization can't enroll.

One is a parent whose only child organizations (the individual Claude organizations beneath it) are Team plans, which is your situation. Team plans can be child organizations under an enrolled parent, but a parent made up of nothing else isn't eligible.

The other is a parent that has a HIPAA-enabled child organization. A single such child is enough to keep the parent from enrolling.